# Who does what: splitting the work of a Sign in with Claude launch

Shipping Sign in with Claude, a beta service, involves an OAuth app in the Claude Console and usually more than one person. This split keeps the slow tasks from landing on the last day.

**Developers** write the code that sends users to Claude and signs them in. It can start from an app or website or from a connector. The connector's sign-up flow is built on the app and website steps, so those come first.

**The DNS owner** handles domain proof. The **Prove your domain** step in the checklist on the app's page hands out a TXT record early. That record goes wherever the domain's DNS is managed, and it can take as long as 48 hours to take effect. During submission, the publisher clicks **Check** and, when the domain reads **Proven**, clicks **Continue**.

**The back-end owner** sets up client authentication if the app is a confidential client, meaning a server authenticates it with a client secret or a signed JWT. This should be finished before publishing.

**The billing or account contact** reports whether a special case applies. Linked billing, an organization-only audience, invoiced billing, and an EU default workspace each change how publishing works.

**The publisher** switches to the organization's default workspace, the only one from which the Console can send a review. This person also saves any pending edits on the app's tabs, because the Console refuses to publish while unsaved changes remain.